**I assumed Bedrock is Bedrock. Are the Claude models that can skip thinking identical on Amazon Bedrock and bedrock-runtime?**

They differ. On Amazon Bedrock, as opposed to Amazon Bedrock (bedrock-runtime), turning off thinking through the Messages API is available for seven models: Claude Opus 5, Opus 4.8, Opus 4.7, Sonnet 5.5, Sonnet 5, Haiku 5.5 and Haiku 4.5. Turning off thinking means the model answers without reasoning up front.

The bedrock-runtime list has those seven plus Claude Opus 4.6, Opus 4.5 and Sonnet 4.6. On either one, set `thinking.type` to `disabled` for Claude Opus 5 and Haiku 5.5, or to `between_tools` for Claude Sonnet 5.5. Those three models require `high` effort or lower.